`BUN_CONFIG_MAX_HTTP_REQUESTS` is the environment variable that raises how many requests each Claude apps gateway replica sends upstream at once, 256 by default. Set it on the gateway container to a whole number from 1 to 65535, then restart the container.

```bash
BUN_CONFIG_MAX_HTTP_REQUESTS=512
```

Adding replicas is the other way to serve more requests at once. Watch memory when changing the limit, because every open request holds memory in the gateway process.